**Q: I tagged Claude in our Slack channel and it answered, so I expected it to go back to replying on its own. It hasn't. Doesn't a mention turn auto-replies back on?**

Not if they were turned off by a setting. When Claude Tag answers a mention, the channel's **How Claude participates** setting stays as it was. Open the channel's Configure page through the **Configure** link in the footer of any Claude reply there, and check that setting. If it shows **Only when @-mentioned**, change it to **Respond automatically**. You can do that on the Configure page or by asking Claude in the channel, and an Owner or a Claude Tag admin can do it in Claude Tag admin settings.